**Why would a server-side option affect my client code?**

*Our tool-handling client for Claude Managed Agents has been in production for a while. Async tools look like one extra field on session create, so my client shouldn't notice, right?*

It would notice. Async tools let the agent keep working while tool calls run, and that changes how the client must answer those calls. A client written for sessions without them was built around an agent that waits for its results.

That's why the recommended split is by age: turn async tools on for new sessions and deployments, and leave them off when the client already exists. If you do want to migrate yours, first read "Update an existing client" in the async tools docs at `https://platform.claude.com/docs/en/managed-agents/async-tools.md`, and change the client before you enable the field.